**The Zoom plugin's virtual-agent skill and its web lifecycle reference**

The Zoom plugin is a partner-built Claude plugin kept in the anthropics/knowledge-work-plugins GitHub repository, under `partner-built/zoom-plugin`. Its job is planning, building and debugging Zoom integrations. Among its skills is virtual-agent, which includes a web reference page titled "Lifecycle and Events (Web)" for Zoom Virtual Agent. That page sets out a six-step lifecycle, an event surface and a method surface, and it is stored at `partner-built/zoom-plugin/skills/virtual-agent/web/concepts/lifecycle-and-events.md`.